A user of a support bot can type text that imitates the operator's reminders, and a tool result can contain the same imitation. This is possible whenever a Claude API application delivers its instructions as text in a user turn, the `<system-reminder>` pattern, because user and tool content can be forged by whatever writes to user-visible input. An operator channel that cannot be spoofed exists on supporting models and platforms (not on Claude Sonnet 5), and it caches just as the reminder does. That channel is the mid-conversation system message, a `role: "system"` entry in `messages[]`.